The input token count in a travel-planning chatbot grew faster each turn than the visible chat history explained. Its developer had been estimating costs by measuring the short reasoning summaries stored with each reply, and the estimates kept coming in low.

With thinking on the Claude API, Claude's reasoning comes back in thinking blocks. A block from an earlier turn that stays in the context of a later request is billed as input tokens, and it counts at the length of the full thinking, not the length of its summary. Measuring summaries therefore undercounts.

Which earlier blocks are kept depends on the model, so the developer should check the behavior of the model the chatbot uses. A block that the API strips or drops isn't billed. For a kept block, the earlier response's `usage.output_tokens_details.thinking_tokens` is a better guide to its size than the summary text.